Kofi, a freelance web developer, typed the address of his dice display by hand in several places in his MCP server. After renaming it once, he can no longer tell whether all the copies agree.

The display is an MCP App, interactive UI rendered inside a Claude conversation, and MCP App resources are addressed with the `ui://` URI scheme. The MCP Apps quickstart server, written in JavaScript, defines the URI once as a constant and uses it in three spots: the tool's `_meta.ui.resourceUri`, the `registerAppResource` call and the content entry's `uri`.

```js
const DICE_UI = 'ui://quickstart/dice';

// 1. in the tool config passed to registerAppTool
_meta: { ui: { resourceUri: DICE_UI } },

// 2 and 3. the registration and its content entry
registerAppResource(server, 'Dice view', DICE_UI, { description: 'Interactive view for roll_dice' }, async () => ({
  contents: [{
    uri: DICE_UI,
    mimeType: RESOURCE_MIME_TYPE,
    text: DICE_HTML,
    _meta: { ui: { csp: { resourceDomains: ['https://unpkg.com'] } } },
  }],
}));
```

`DICE_HTML` is the markup string. The host reads the tool's field, fetches that resource and renders its HTML in a sandboxed frame.